After Oskar, the Claude Enterprise Owner at a design agency, chose one starting model for the whole company, a colleague reported seeing a different model in another Claude product. Oskar suspects that his setting failed to save.

The setting may be fine. In Claude Enterprise, the same organization default model can resolve to different models depending on the surface, meaning the place where members use Claude, such as Claude chat or Claude Code. New conversations start on the default on every surface that supports it. Where the chosen model isn't available in a product, that product falls back to Anthropic's recommended default.

Oskar checks whether his chosen model is available in that product. Other causes are possible too: a custom role's default overrides the organization default, Claude Code's managed settings can pin its default model, and a member's own model switch carries to their next conversation.